# Timeline: A Lightweight CRM from Setup to Upgrade

This sequence follows the instructions that the crm-autopilot skill, in Anthropic's Small Business plugin, gives Claude for owners with no CRM (customer relationship management system).

**First conversation.** Claude introduces the "lightweight CRM" without framing it as a downgrade, since most such owners have kept their pipeline only in their head. The sample introduction ends by promising a clean export to a real CRM, which the skill stresses because owners fear getting stuck in a spreadsheet.

**Setup.** Claude asks once where it should live. Google Sheets or Excel is the default, as anyone can open, share and take it along. Notion (better for notes, worse for numbers) suits existing users, and a local file serves when nothing is connected. For existing users, Monday.com is rated strongest of the three tools: items act as records, per-column updates and both read and write work, and its contact timeline holds emails, calls, meetings and notes. For daily users, maintaining their boards beats a sheet they would forget.

**Everyday use.** Contacts are resolved by matching rows, not searching an API, the only real difference from the skill's HubSpot path. Email comes first, then name and company. Ambiguous cases go to the owner, because a bad merge is harder to unpick in a spreadsheet.

**Outgrowing it.** An upgrade is suggested only past about 150 open deals, when several people need to edit simultaneously, or when the owner wants reporting the sheet cannot do. The sample wording:

```
You're at 180 open deals and Teri's editing this too. That's about where a
spreadsheet starts costing you more than it saves. Worth a look at HubSpot —
everything here exports straight in.
```

Claude says this once; owners who declined a CRM usually had a reason, and nagging annoys.